Previewing an animation while working with Claude is possible through screenshots: Claude can capture an image of an artboard or a layer to show how the result looks. Claude can likewise start from an idea or a brief and build a new file and animation, or open existing ones to browse, inspect and edit them. All three capabilities come from the Claude marketplace connector for Jitter, the motion design platform.